**`code_execution_20260120` in the Anthropic C# SDK**

`code_execution_20260120` is a code execution tool for the Claude API. The Anthropic C# SDK added support for it in version 12.30.0, released on 2026-06-18, and the release notes described the tool as new. An earlier code execution tool, `code-execution-2025-08-26`, had been supported by the C# client since version 12.0.0 (2025-12-10), so the two identifiers entered the SDK about six months apart.